Marisol builds scheduling tools for a tutoring company, and her Zoom integration has started failing during authorization with a four-digit error code in the 4700s. She suspects that her app's permissions are involved and wants to know where to look the number up.

She is using the partner-built Zoom plugin in Anthropic's knowledge-work-plugins GitHub repository, a Claude plugin for planning, building, and debugging Zoom integrations. Its OAuth skill includes a troubleshooting page titled "Scope Issues", which gives the common OAuth error codes as the range 4700-4741. That page does not explain individual codes. For specific error details it points to `../references/oauth-errors.md`, which it describes as the complete error reference.

Marisol checks that her code falls between 4700 and 4741, then opens `partner-built/zoom-plugin/skills/oauth/references/oauth-errors.md` to look for the details of her particular error.